**`the watch reached its time limit`**

`the watch reached its time limit` is the reason that Claude Code gives when about seven days have passed in a watch. A watch is Claude's ongoing work on a pull request, which starts after the review by `/ship` or when you type `/steward`. The reason follows "because" in the line that starts `Stopped watching`. If that line gives a command, type it to start the watch again.